**Approved in the browser, then the sign-in timed out**

Yuki, a translator, clicks **Connect** on a plugin's glossary connector in Claude Desktop on 3P (third-party) and approves access in her browser. The browser asks whether to open another app, and she dismisses the prompt. A while later she sees "Sign-in for `<server-name>` timed out."

Signing in to a plugin's remote MCP server depends on a `claude://` link reaching Claude Desktop. If the link doesn't arrive within five minutes, the sign-in times out.

One cause is that the browser doesn't open the link, either because the user doesn't let it open Claude Desktop or because a browser policy blocks `claude://` links. Yuki should try again and allow the browser to open Claude Desktop. If it still fails, her administrator should check browser policy, and also whether the authorization server's consent page blocks the link.